Two needs come up during hard work in Claude Code: putting more compute toward a problem, and keeping the main agent's context window free of clutter. Handing individual tasks to separate agents, called subagents, keeps the main context focused. For the additional compute, no configuration step is involved at request time. You add the words "use subagents" to the end of the request.